A research lab's software lead decides that Claude should still read the analysis code on GitHub but no longer change it. Claude's access to the other projects should stay the same.

Update Bundle Repositories in the Claude Tag beta organization API makes the change. A Bundle, the set of grants attached to Slack channels or workspaces, keeps two lists of GitHub repositories: one with write access and one with read-only access.

```
POST /v1/organizations/claude_tag/bundles/{bundle_id}/repositories
```

Each list sent replaces the stored one. A list left out is unchanged, and null or an empty list clears it. Moving a repository from one list to the other requires sending both lists, so she sends the write list without the analysis repository and the read-only list with it, keeping the other entries. Any entry a list does not already hold must be available to the organization. Bundles managed in claude.ai return 400.